**Q: Contract with Anthropic is signed. What working habits should our legal team plan around Claude?**

Anthropic suggests planning for three. First, decide how a lawyer stays in the loop, visibly directing the work so that what Claude produces is the attorney's draft and not a substitute for advice. Second, work out how Claude's output will be verified against primary sources. For research, that could mean an attorney reading the cited opinion itself before relying on Claude's summary of it. Third, settle how the team will document its AI use. These practices apply to the kinds of work lawyers bring to Claude, such as research, drafting, contract review and litigation prep. They are Anthropic's suggestions and not legal advice, and the right approach depends on your jurisdiction, clients and matters.